`formulas.md` is a reference file in Anthropic's GitHub repository anthropics/financial-services, titled "Formula Reference". It sits at `plugins/agent-plugins/model-builder/skills/3-statement-model/references/formulas.md`, which places it inside the 3-statement-model skill of the model-builder agent plugin. Its opening instruction to Claude reads: "Use the formulas outlined in this reference document unless otherwise specified by the user." The formulas are therefore defaults, and a user's explicit instruction takes precedence over them.